**Is there a known catch with Workload Identity Federation for Anthropic's Terraform provider on GitHub Actions?**

There is one, and it concerns how you configure federation. Setting `ANTHROPIC_FEDERATION_RULE_ID` and the other federation environment variables fails wherever the Claude API accepts an identity token only once, which is the default situation on GitHub Actions. The trouble is that `terraform apply` makes two connections, and the identity token is good for only one of them.

Use a Workload Identity Federation profile instead and select it with `ANTHROPIC_PROFILE`. A profile saves the access token, so the second connection has one to use. For the beta provider, that profile is the recommended pipeline credential, and the environment variables shouldn't stand in for it.